**How many time buckets fit on one page of the legacy cost report**

A page of daily cost from the Claude API's legacy Get Cost Over Time endpoint (Claude Enterprise plan, `read:analytics` key) holds 7 buckets by default and can hold up to 31. Hourly pages start at 24 and reach 168, while per-minute pages start at 60 and reach 256. No page size below 1 is allowed. The page size is requested with `limit`, and the granularity that determines its default and cap is `bucket_width`: `1d` when unspecified, otherwise `1h` or `1m`.

```
GET /v1/organizations/analytics/cost_report?starting_at=2026-03-01T00:00:00Z&bucket_width=1d&limit=31
```